Slash commands are one example of how Model Context Protocol (MCP) prompts, the templates a server exposes to clients, reach the user. Prompts are typically triggered through user-initiated commands in the user interface, which lets people naturally discover and invoke the ones available. MCP does not require slash commands or any other specific user interaction model, so implementors can expose prompts through whatever interface pattern suits their needs.